**Architecture decision record: restrict budget removal on Claude Managed Agents sessions**

**Context.** Our service starts Claude Managed Agents sessions in two ways: directly, and through scheduled deployments. Both can carry a budget, a hard ceiling on list cost (consumption priced at public list rates), but the rules for editing it differ.

On a session, the budget exists only if the create call included it, and adding one afterwards is a 400. Sending an update with `budget: null` deletes it for good, with no way to re-add it. A scheduled deployment's budget is copied onto each session that the deployment fires, and the deployment's own budget can be cleared and later re-added.

**Decision.**

- Every direct session is created with a `budget`.
- Operators who need more room on a session change its cap. The admin tool does not offer removal as a routine action.
- An audit listener records removals by watching for `session.updated` events that carry `budget: null`, since no separate flag marks them.
- Deployment budgets get their own editing screen, so nobody assumes that session budgets are reversible too.

**Exception.** Budgets need a list price for every model involved. If a running budgeted session's usage comes to include a model with no list price, changes to its budget are rejected, and removal is the only way to resume it. The tool allows removal in that case after a confirmation stating that the session will stay uncapped.

**Consequence.** Budgeted creates fail with a 400 when the agent, or any roster agent including the advisor's model, uses an unpriced model, so agent configurations are reviewed for this before rollout.